# Anatomy of an /alts-brief File

The /alts-brief skill in Anthropic's Claude for Financial Advisors plugin (GitHub repository anthropics/claude-for-financial-advisors) prepares an advisor to review a client's alternative investments, or "alts". It tells Claude to write the brief to a markdown file first. When a file of that name is already in the working folder, Claude must ask the advisor before replacing it. The file carries client data, so it holds what the review needs and nothing more.

An **Executive Summary** opens the brief: two or three sentences in plain English on the household's alts picture, including its position against the target in the investment policy statement (IPS). A "read" is a data pull from one connected platform. If a read returned nothing, or the target is unknown, the summary reports that gap and does not describe a picture the brief lacks.

Above the position table sits a **Sources** line. It names each platform read along with its status, one of `OK`, `NOT CONNECTED`, `NOTHING FOUND` or `PARTIAL`. A liquid platform that the advisor did not name as book of record appears as "not read — [system] is the book of record". Alts data is attributed to iCapital, Addepar or CAIS, figure by figure when the book spans more than one.

The position table precedes the flags because the flags cite its rows. Flags have a heading of their own, which lets an advisor who is short on time go straight to them.

After these comes a short part titled **For the advisor**. It lists each question that the brief was written around instead of waiting on, worded so that the advisor can answer in a word. Those questions appear in the file and are repeated in chat; asking them in chat never replaces asking them in the file.